To stamp his usage dashboard with a "current as of" time, Emeka prints the server clock, which overstates how fresh the numbers are. The legacy Claude Enterprise endpoint `GET /v1/organizations/analytics/usage_report` (API key with the `read:analytics` scope) returns the right value in `data_refreshed_at`, the RFC 3339 timestamp of the newest data refresh that the request reads.

The timestamp is determined when the first page is served, and later pages return the same value unless the first page returned null. A null means that no export yet covers any part of the requested range, and in that case every bucket's `results` list is empty. Emeka displays `data_refreshed_at` in place of the clock and shows "data not yet available" on null rather than zero usage. New integrations should use `GET /v1/organizations/analytics/usage`.